**Q: I assume what impressed startups about Claude Tag was always the speed. And what should we try once the obvious uses are covered?**

Speed was only part of it. The authors of Anthropic's Claude Tag guide for startups, who spoke with eight startups using Claude in Slack, concluded that the "wow moments" weren't always about speed. Often Claude found something no one had asked it to look for. At other times the surprise was its restraint, or an unexpected exchange. For teams unsure where to go next, the guide suggests tagging Claude and asking what it has learned about the organization and which use cases it would expand to.